**Troubleshooting: the code exchange timed out and the tokens never arrived**

**Context.** In Linked billing, the beta Claude Platform OAuth feature for billing Claude API requests to a customer's Claude organization, the code exchange returns a connection ID and OAuth tokens after the customer approves. A timeout can lose that response.

**First, retry.** A code works once, but retrying after a timeout is safe. If the first attempt never reached `auth.claude.com`, a retry within the code's 5 minutes succeeds. If it did get through, the retry returns `invalid_grant` and changes nothing. Check whether the customer is linked, then follow the matching case.

**Not linked.** Begin again from the pushed authorization request. Should that request fail, don't redirect the customer's browser.

**Linked with `billing:attribution` alone.** Send the customer to approve the same scope again. For a connection that has `billing:attribution`, a second approval of `billing:attribution` yields the existing connection ID plus a new access token. Store the token, along with the connection ID that you missed the first time.

**Linked with `billing:attribution offline_access`.** A repeat approval won't recover anything here. When those same scopes are approved again, the exchange answers `invalid_grant` and leaves the connection untouched. The way to obtain new OAuth tokens is to unlink the customer, then have them link again.

| State after the lost response | Fix |
| --- | --- |
| No link | New pushed authorization request |
| `billing:attribution` | Approve again with the same scope |
| `billing:attribution offline_access` | Unlink, then link again |